**I've integrated plenty of APIs and normally get tokens working first. Am I right that the Zoom plugin's REST skill wants me to read about the API's design before that?**

You're right. In the `build-zoom-rest-api-app` skill, the Zoom REST API reference within the partner-built Zoom plugin in Anthropic's knowledge-work-plugins repository, understanding the API design is step 2 of the Quick Start Path for newcomers, and setting up authentication is step 3.

The design step points to `concepts/api-architecture.md`, which covers these topics:

- base URLs
- regional endpoints
- the rules for the `me` keyword
- Meeting ID versus UUID
- double-encoding
- time formats

Once you've read that, the path moves on to `concepts/authentication-flows.md` for OAuth setup.